# Decision Guide: `server/discover` or the MCP Server Card?

Two overlapping mechanisms let a client learn about a Model Context Protocol (MCP) server. SEP-2575, the stateless MCP proposal (created 2025-06-18, status Final), intentionally retains both.

| | `server/discover` | MCP Server Card |
| - | - | - |
| What it is | An RPC | A `.well-known/mcp.json` document |
| Where it is defined | SEP-2575 | The SEP-2127 proposal |
| Transports | HTTP and STDIO, consistently | HTTP-based discovery |
| Strengths | A unified RPC interface | No auth required, cacheable, indexable |

**Choose the Server Card** when discovery happens over HTTP and the description should be readable without authentication, stored in a cache or indexed.

**Choose `server/discover`** when the same discovery logic has to work over STDIO too. This matches a wider goal of SEP-2575: stateless behavior is the same on both transports, so developers can switch a service between them without significant application changes and can proxy between them correctly with less effort. Divergent transports would leave feature gaps, confusion and incompatibility.

**Offering both** is consistent with the design. The two should be aligned on content where applicable, so that the document and the RPC describe the server in matching terms.

**A change to account for when reading discovery results.** After SEP-2575 became Final, PR #3002 removed the top-level `DiscoverResult.serverInfo` field. The same PR introduced `io.modelcontextprotocol/serverInfo` in the `_meta` (metadata) field of results, and dropping the older field avoided representing server identity twice. This metadata is optional: servers SHOULD include it on every result unless specifically configured not to, so a client looks for server identity in result `_meta` and allows for its absence.